The Account Overview template of the Common Room plugin's account-research skill, in Anthropic's knowledge-work-plugins repository, has eight sections. Snapshot is 2–3 sentences, followed by Key Details and CRM & Ownership. Scores are given as raw values or percentiles. Signal Highlights lists the 3–5 most important signals with dates. Top Contacts shows the top 5 and flags new arrivals and anyone who left. RoomieAI Research covers Common Room's research answers, and Recommended Next Steps closes with 2–3 specific, signal-backed actions.